A media producer at a trade association has a tool that pushes files into Zoom Events, some in one go and some in several parts. He wonders whether each way of sending needs its own permission.

One permission covers them all. The Zoom plugin in Anthropic's knowledge-work-plugins repository carries a reference of granular OAuth scopes, the per-endpoint permissions for Zoom's API, and it gives the same scope to all three Zoom Events file endpoints: "Initiate and complete the multipart file upload", "Upload events multipart files" and "Upload events file". Each is listed with these two forms:

```
zoom_events:write:file_upload
zoom_events:write:file_upload:admin
```

His multipart uploads, including the steps that start and finish them, and his uploads through "Upload events file" therefore use `zoom_events:write:file_upload` or its `:admin` form.